**Ending Claude's AWS access before its credentials expire**

Claude can simply sign in again and receive new credentials if its AWS sessions are ended while sign-ins remain open, so order matters. Begin by blocking sign-ins. One way is to edit the trust policy so that Claude's tokens are refused; the other is to remove the connection in Claude Tag's **Cloud roles** table, using **Remove** on the role's row followed by **Remove role**. Give either change roughly a minute. Only then go to IAM and choose the role's **Revoke active sessions** option.